The tax-season-organizer skill in Anthropic's Small Business plugin has a combined case for users who need both of its modes, the quarterly estimated tax calculation and year-end 1099 prep. A request for a "year-end summary" can be such a case. The skill fixes the order: Claude runs 1099 prep first, because it drives the most action items, and runs the quarterly estimate last.